As IT administrator for a 200-person software company, Olu maintains the correct connection details for the internal ticketing system. Developers keep their own copies in Claude Code, some of them outdated, and his reminder emails haven't fixed that.

The `managedMcpServers` managed setting addresses it. An MCP server connects Claude Code to an external tool, and one that an organization provides through this setting ranks above every other source in the precedence order:

- local scope
- project scope
- user scope
- plugin-provided servers
- claude.ai connectors

When any of these duplicates the organization's server, Claude Code connects the organization's definition. A developer's private local entry, normally the highest of the five, loses to it as well.

This behavior requires Claude Code v2.1.259 or later, so Olu should confirm that developers run that version or a newer one before relying on it.